At the end of each month, Carlos, who owns a plumbing firm, asks Claude for one piece of work after another and loses track of which request comes next. He wants to ask once, but he also wants a say along the way.

The Small Business plugin for Claude includes skills that chain other skills. A skill is a set of instructions for one task, and some of them run a few of the others in sequence. For example, `/close-month` runs `month-end-prep`, `cash-flow-snapshot` and `report-builder`. `/pay-the-bills` and `/plan-payroll` work the same way, each with its own sequence. Claude asks for Carlos's decision between steps, so the larger job stays a single ask. He starts one by typing `/` in the chat bar and picking it.